**Testing a Claude Code plugin install before release**

*Validation passes. Anything else I should do to be sure it works once people install it?*

Yes, install it yourself from a local marketplace. A marketplace is a JSON catalog listing plugins and where to fetch them, so create one locally that lists your Claude Code plugin, then add it from your shell:

```bash
claude plugin marketplace add ./path-to-marketplace
```

Install the plugin from that marketplace and start a Claude Code session to confirm it loads.

If your plugin has an eval suite, run that too:

```bash
claude plugin eval
```

This command catches regressions when you change the plugin. It's a step only for plugins that have such a suite. Before each later release, confirm again that the new version loads.